**Session create gets rejected on Claude Platform on AWS as soon as I add a memory store, yet I read that self-hosted Managed Agents environments accept them. What gives?**

The general rule has a platform exception. Self-hosted environments do accept `memory_store` resources, but on Claude Platform on AWS a memory store cannot be attached to a session on a self-hosted environment, and the request is refused at session create. Moving to Claude Models on Google Cloud (Anthropic managed) wouldn't help, because memory stores are unsupported for self-hosted sessions there too.

The limit applies only to the `self_hosted` type. On both platforms, a session on a `cloud` environment attaches memory stores as usual, so run the sessions that need a store there.